A copywriter for a budgeting app has been asked for a batch of Quora ad ideas by next week. Readers will meet the ads while looking for answers, so she wants each idea to suit the reason someone asked the question, and she wants the promises to match what the product's page says. Automations.app's Quora Ads Optimizer plugin for Claude contains `quora-ads-creative-brief`, a skill that drafts and reviews Quora Ads concepts in three formats: text, image and video. It works by question intent and verified landing-page claims, which are the two things she cares about. Since the skill both drafts and reviews, she can use it to produce new concepts or to check ones she has already written herself.